Suppose a teammate uploads a project file on the same day that the organization adds its own encryption key, and a later search doesn't return the file. On Claude Enterprise this is a known possibility, though it isn't certain to happen. Same-day content can stay absent from search results until its next update. The behavior applies to organizations that use customer-managed encryption keys (CMEK).